The logs of a travel itinerary app show something odd. One Claude API response holds a `tool_use` block for the app's own booking lookup and a `server_tool_use` block for a web search, but no search result follows. The developer starts filing it as a lost result.

The response is valid. A `tool_use` block asks your code to run a client tool, while a `server_tool_use` block records a call to a server tool, which Claude runs internally. A single response can carry both kinds, with the server call lacking its result block. That absence means the server tool call is not complete yet, and its result block arrives in a later response. The app's parser should treat the search as pending, and it should not mark it as failed.